A device manager at an engineering consultancy disabled MCP for Claude Code by deploying `managed-mcp.json` with the empty map `{"mcpServers": {}}`. Terminal sessions are clean, yet a consultant working in the Code tab of Claude Desktop still uses a file-indexing server that he added to the desktop app himself.

This is expected: in local Code tab sessions, servers that users add to Claude Desktop still load even under the empty map. Blocking them takes an empty allowlist that users can't broaden, set where Claude Desktop reads the organization's lists:

```json
{
  "allowedMcpServers": [],
  "allowManagedMcpServersOnly": true
}
```

One more setting matters. She must not set `desktopMcpServersListScope` to `"off"`. With `allowedMcpServers` at `[]`, `allowManagedMcpServersOnly` at `true` and that scope not turned off, the user-added desktop servers are blocked in those sessions.